Scripts survive one particular failed restart in Claude Managed Agents (beta) sessions that use async tools. The conditions are that the thread was idle with a call waiting on you, that such a call is still unanswered, and that an error from outside a model request hits while the server starts the thread again. The error in question is a `session.error` event with `retry_status` of type `exhausted`. In this case the scripts remain open, and the new idle event reports `requires_action`, the same reason the thread had before.